**We keep Claude Tag credential IDs in our own config. Which ways of swapping the secret will leave those IDs stale?**

A person entering the secret in claude.ai will. The Activity Feed records `ccr_agent_proxy_credential_rotated`, with the new `id` in `credential_id` and the old one in `previous_credential_id`.

Two routes keep the `id`:

- **A request to the Claude Tag API** (beta, Claude Enterprise only) is recorded as `ccr_agent_proxy_credential_updated`.
- **A sign-in or automatic renewal for an `oauth2_authorization_code` credential** is recorded as `ccr_agent_proxy_credential_rotated`, with no Bundle ID.

A "rotated" event alone therefore doesn't prove that the `id` changed. Watch for `mcp_oauth` credentials too: a sign-in there is recorded as one credential created and another deleted.